**Q: I love that the Research Desk keeps a shared memory across all its analysts. But what actually checks that an analyst saved anything there?**

The outcome rubric checks it. In the Research Desk, Anthropic's Claude Managed Agents workshop sample in anthropics/cwc-workshops, each filing analyst writes what it learned into a shared memory store, the desk memory. The fourth criterion of the filing-analysis rubric, "Memory note written", sets three conditions. A note must exist in the desk memory at the path given in the `memory_note_path` field. That note must cover the same filing the analyst analyzed. The template's sections must also be present in it. A note saved at a different path, or one about another filing, does not satisfy the criterion.